**A runner job that can no longer enter a submodule**

Sven's automation on a Claude Code self-hosted runner, with workspace trust, updates a firmware repository and a shared library included as a git submodule. Claude used to move into the submodule with the `EnterWorktree` tool. After an upgrade, that step is refused.

This was a breaking change in Claude Code 2.1.352 (December 17, 2026). On the self-hosted runner with workspace trust, `EnterWorktree` was changed to refuse a submodule or a repository that the session didn't start with.

Two alternatives exist. The session can use `cd` to move into the directory, or Sven can add this option in his wrapper, with the directory's location in place of `<path>`:

```
--add-dir <path>
```